Everything about the checkout problem lives in Omar's head. The founder can talk about it for an hour, but when he opens a document to write it down for his engineers, he gets two sentences out and stalls.

Claude Cowork can start with questions instead of a draft. Including "Interview me first" in a prompt for a PRD (product requirements document) turns the blank page into a guided conversation. Cowork draws out the problem, the users, the constraints, and the metrics before it writes any of the spec. Omar's prompt begins:

```
Write a PRD for the checkout problem. Interview me first about the problem, who hits it, the constraints, and how we'd measure success.
```

He answers each question honestly, since honest interview answers are among the inputs that improve the draft most. The rest of his prompt says which template to draft in.